When someone closes Oren's terminal assistant, it immediately kills every helper process it started, giving none of them a chance to finish on their own. He would like a gentler exit that still never hangs.

The helpers are Model Context Protocol (MCP) servers on the stdio transport, meaning his assistant is the client and each server is its child process. Specification version 2026-07-28 describes the order in which a client SHOULD initiate shutdown:

1. Close the input stream to the child process.
2. Wait for the server to exit.
3. If it has not exited within a reasonable time, forcibly terminate the process using the mechanism appropriate for the operating system.

Force comes last because servers SHOULD exit promptly once their standard input closes. Oren replaces the instant kill with close, wait, and a timed fallback.